# Support reply: "We set `default` and our threaded chat still gets refused"

> Our chat app calls `claude-opus-5-5` on the Claude API through a message thread, with `fallbacks` set to `"default"`. Some turns still end in a refusal. What should we try?

Thanks for the details. Server-side fallback, currently in beta, retries a refused request on another model, but two parts of your setup can each leave a refusal standing.

**The `"default"` value.** The category of a given refusal might have no recommended model that your account can access. If `claude-opus-5-5` has permitted fallback models, try naming them in `fallbacks` instead. Retrieve the model with the beta to see them in `allowed_fallback_models`:

```text
GET /v1/models/{model}
```

Pick only from that list. An entry that names a model outside it, `claude-opus-5-5` itself, or a model that you can't access gets a 400 error beginning `'{entry}' is not a valid fallback target for '{model}'`.

**The message thread.** When a request is on a thread, the API might skip a fallback model. To reach the skipped model, resend the whole conversation without a thread.

One caution as you build that unthreaded path: make sure it still sends `server-side-fallback-2026-07-01`. Without an accepted `server-side-fallback` beta, the request fails with the 400 error `fallbacks: Extra inputs are not permitted`. You would see identical text on a platform that doesn't take the `fallbacks` field at all, and on such a platform the way forward is client-side fallback.